On Google Cloud (Anthropic managed), the beta Respond to Review Case endpoint is reached through `claude.googleapis.com`, with the project in the URL path. It sends an organization's conclusion on a compliance review case, a record of messages that Anthropic flagged, and closes the case. The bearer token in the `Authorization` header comes from `gcloud auth application-default print-access-token`.

```bash
curl https://claude.googleapis.com/v1/projects/$ANTHROPIC_GOOGLE_CLOUD_PROJECT/locations/global/claudeOrganization/invoke/v1/compliance/review/cases/$CASE_ID/respond \
    -H 'Content-Type: application/json' \
    -H 'anthropic-version: 2026-10-21' \
    -H "Authorization: Bearer $(gcloud auth application-default print-access-token)" \
    -d '{
          "determination": "no_violation"
        }'
```